After a server crash, the operator of a bike-shop inventory agent restarts everything and finds files from yesterday's sessions still on disk under `/mnt/memory/`. Several sessions run on this machine and share its filesystem.

The files are working copies of memory stores. In a self-hosted sandbox for Claude Managed Agents (beta), Anthropic hosts the store, and the worker process keeps a local copy under that path while serving a session. The worker normally deletes the copy when it finishes with the session. One that exits without running its teardown, as this one did, leaves the copy behind.

Three jobs fall to the operator:

- cleaning up leftover copies
- setting the permissions on `/mnt/memory/`
- isolating sessions that share a filesystem from each other

He can add a cleanup step of his own for copies whose sessions are no longer being served, and review who can read that path.